**What to connect before asking Claude for a briefing**

For Claude to brief you on Slack threads, Notion tasks and a web dashboard, each source has to be reachable first. Slack, Notion and any other tool you want included each need a connector. Dashboard access comes from installing Claude in Chrome and adding it as a connector as well. All of this serves a Cowork session, which you start either in the downloaded Claude Desktop app or on Claude.ai with remote sessions, a route whose availability depends on your plan.